Knowing that a replacement was written tells you the file changed, but not that the program still works. The recommended follow-up is to run tests on the modified code, or to confirm in another way that it behaves as expected. When the file is Python, a light first check looks for syntax errors by parsing the contents:

```python
ast.parse(f.read(), file_path)
```

Here `f` is the edited file opened with `"rb"`. This step is the practice of verifying changes made through the Claude API's text editor tool, `str_replace_based_edit_tool`.